**A claims tool that returns everything**

An insurance claims assistant on the Claude API has one data tool, which returns every policy in the database. To answer a question about a single claim, the model receives all of them, and each record is billed as input.

Tools should be narrow accessors instead of broad data dumps. The two shapes compare like this:

```text
get_all_policies()      broad: every record enters the context
get_policy(claim_id)    narrow: only the relevant policy
```

The developer replaces the first with the second, so a call brings back what the task needs. Some tools still have to return lists, such as recent claims. Those should accept `limit`, `fields` and `date_range` parameters, letting the model bound how many records come back, which attributes they include and what period they cover. An eval run then confirms that any extra lookups have not cancelled the saving.